**True or false: five beliefs about Linked billing**

Linked billing lets your app bill requests to a customer's Claude organization. It is part of Claude Platform OAuth, a Beta Service whose endpoints, parameters and behavior can change and that might not be suitable for production use.

**1. A linked customer can choose a different organization just by approving again.**
False. The approval page lists only the linked organization until an unlink takes place. Billing through another of the customer's organizations means unlinking first and linking afterward.

**2. After such a move, the old spend cap for your app keeps protecting the customer.**
False. The first organization's cap is not transferred to the other organization.

**3. Once a customer leaves their own API key for Linked billing, every feature is still charged to them.**
False. Message Batches, Claude Managed Agents and billable code execution can't bill a customer, so your organization pays. An organization that Anthropic has limited to billing customers can't use them at all.

**4. The rate limits and data terms on those migrated requests are yours.**
True. The requests run in your organization. The customer's zero data retention, business associate agreement (BAA), customer-managed encryption keys (CMEK) and IP allowlist have no effect on them.

**5. If `POST /v1/user_profiles/{id}/unlink` returns `503`, a later `200` proves that the cleanup finished.**
False. Repeating the call with backoff is effective only within a day of the first request, and it also ends a connection that the customer created since. After a day, the repeat can return `200` and an empty list without revoking the remains of the connections that the failed request ended, which may still hold OAuth tokens or billing access.